**Q: I'm the Owner of our Claude Team organization and have a URL for a remote MCP server. How do I make it available to everyone?**

Add it as a custom connector in organization settings; the steps are the same on Enterprise. Custom connectors reach unverified services where Claude can take actions, so review the security and privacy guidance first.

1. Open **Organization settings > Connectors** (claude.ai/admin-settings/connectors).
2. Select **Add** or **Add connector**, then the custom connector option. Choose **Web** if asked for a type.
3. Enter the Model Context Protocol (MCP) server URL, and click **Continue** if it appears.
4. Check or enter the name, choose how people sign in, and enter any credentials. Keep options marked **Detected** unless the server's documentation says otherwise.
5. Click **Add**.